**I'd love to display the advisor's guidance in our dashboard for Managed Agents sessions. Which setting makes it visible?**

No setting controls it. Readability is the advisor model's policy, and it mirrors the result variants of the Messages API advisor tool. In Claude Managed Agents (beta), an advisor that returns plaintext, such as Claude Opus 4.8, delivers readable text on the event stream. One that returns redacted results, such as `claude-opus-5-6`, delivers this placeholder on every client surface:

```json
[{"type": "redacted"}]
```

The agent still reads the full advice server-side in that case. For a dashboard, choose a plaintext advisor, but check the advisor tool's model compatibility rules first, because some agent models pair only with redacted-result advisors. Amazon Bedrock doesn't offer advisor models.